A podcast network on Google Cloud has a chat tool for show notes and plans an agent that researches guests. The team wants Claude's earlier reasoning handled the same way in both and must choose between two Google Cloud offerings.

What they are comparing is preserved thinking, the feature that determines which returned thinking blocks a model can use in later turns. The model lists match. Claude Models on Google Cloud (Anthropic managed) and Claude Models on Google Cloud (Google managed) each list the same nine models as the Claude API: Claude Fable 5.2 and 5.1, Claude Mythos 5.2 and 5.1, Claude Opus 5.6 and 5.5, Claude Sonnet 5.6 and 5.5, and Claude Haiku 5.5.

The APIs differ. The Anthropic managed offering lists preserved thinking for the Messages API and Managed Agents, so it covers both products. The Google managed offering lists it for the Messages API only.